**Making a slow tool function async changes nothing for Claude's pacing**

After noticing that Claude pauses during a sluggish tool call, a developer might rewrite that function as async and expect Claude to proceed in the meantime. With Anthropic's SDK tool runner (beta), the pause remains: Claude holds until each result comes back. Async functions in application code have no connection to the API capability being sought. That capability is named async tools, belongs to the Messages API, and is reachable only through a loop you write yourself.